**`Plugin not loaded: its manifest ... was not read`**

This Claude Code message concerns a marketplace plugin's manifest, the file at `.claude-plugin/plugin.json`. Claude Code couldn't confirm that the manifest is inside the plugin. For a plugin in a local marketplace, it couldn't confirm that the manifest is inside that marketplace either. As a result, nothing from the plugin loads. You see the message in the **Errors** tab of `/plugin`, and the reason at the end of the message states what Claude Code found.